Thinking titles are eligible for zero data retention (ZDR). They are a beta feature of the Claude Messages API that streams short status lines about what Claude is working on while it thinks, enabled with `thinking.display` set to `"titles"` and the `thinking-display-titles-2026-12-01` header. The ZDR eligibility has a qualification: restrictions apply to Covered Models.